An alert template at a veterinary clinic network reads "Organization deleted" whenever a previously healthy organization keeps returning 404. The developer wrote it on a guess, and the guess covers one case out of several.

When the Compliance API's Security posture endpoint returns a 404 on several consecutive runs for an organization that earlier returned a 200, any of these can be behind it:

- The Security posture page was turned off for the organization.
- The organization was deleted.
- Your access ended for that organization.
- Security posture ended for that organization.
- The endpoint ended for that organization.

A better alert states what was observed and goes to a person once. That person checks with someone who has access to the Security posture page, and contacts the Anthropic representative if the page was not turned off.